**The Unauthenticated state in the Zoom Apps SDK**

Unauthenticated is the first of the three guest mode authorization states in the Zoom Apps SDK, coming before Authenticated and Authorized. It covers external guests who have no Zoom account. For a participant in this state, `getUserContext`, the SDK call that reports on the current user, returns minimal data with no user ID. API use is very limited as well. This description comes from the Zoom plugin's guest mode example in Anthropic's `knowledge-work-plugins` repository.

```javascript
const user = await zoomSdk.getUserContext();
```